Claude Platform on AWS supports Claude Managed Agents memory stores in beta, with one limit tied to where a session runs. Sessions on self-hosted environments can't attach memory stores on this platform. A memory store is what lets an agent carry information such as user preferences or project conventions from one session into the next, so a self-hosted session on Claude Platform on AWS can't draw on a store for that purpose.